No account ID has to be entered for one of the ERP connections that the Claude for Manufacturing plugin supports, because signing in is what selects the account. This connection can write as well as read, and the user sets it up by enabling its connector in Claude's connector settings. The `known-systems.md` setup table gives these details in its row for Oracle NetSuite.